**Granting invoke rights on models alone leaves out the profiles**

By default, a self-hosted Claude Managed Agents server on Amazon Bedrock adds `us.anthropic.` to each model ID, and the result names a cross-region inference profile. So the signing AWS identity needs its invoke rights on inference profiles as well as on models. First enable the models you use in the account. Then grant that identity, on both kinds of resource, `bedrock:InvokeModel` and `bedrock:InvokeModelWithResponseStream`.